A QA engineer on WSL gave Claude Code's sandbox access to a folder of test fixtures months ago. After an update, sandboxed commands can't open the folder, even though its path appears in his settings.

A close look shows an invisible typo, a space after the last letter. Claude Code 2.1.349 (December 16, 2026) changed how sandbox paths that end in a space are treated on macOS, Linux and WSL: `allowRead` and `allowWrite`, the settings that open paths for reading and writing, open only that exact name. His entry names a folder with a trailing space, not the real one.

```
"/data/fixtures "   opens only the name that ends in a space
"/data/fixtures"    the folder he meant
```

He removes the stray space, then checks his other `allowRead` and `allowWrite` entries for the same mistake.